One kind of Claude Managed Agents (beta) environment is defined by a single key and value. It has no use for `networking` or `packages`, and it leaves the agent's `web_search` and `web_fetch` tools unlimited at the environment level. A developer who needs limits on those tools sets them in the agent toolset, with `enabled: false` or with `allowed_domains` / `blocked_domains`. This is the self-hosted type, whose whole `config` is `{"type": "self_hosted"}`.